A logistics company's IT lead wants a dashboard showing what each plugin currently gives employees in Claude. Her first draft fetches every plugin, then fetches every version of each one to work out which is live.

The Plugins API, available to Claude Enterprise organizations only, makes the second step unnecessary. Its plugin object describes a plugin in one of the organization's marketplaces or in a member's personal marketplace. Six fields describe the served version, meaning the version members receive: `display_name`, `description`, `manifest_version`, `content_scan`, `components`, and `reach`. The `reach` field is `contained`, `privileged`, `remote`, or `null`. A list call therefore shows what members are being served. With the Python SDK and an Enterprise Admin API key that has the `read:plugins` scope:

```python
client = anthropic.Anthropic()

plugins = client.organization.plugins.list(owner_type="organization", limit=20)

for plugin in plugins:
    print(f"{plugin.id}: {plugin.name}")
```

The loop fetches more pages automatically.